**HIPAA readiness is on: which document settles feature coverage?**

One organization accepted standard terms in the Claude Console. Another negotiated custom terms with Anthropic's sales team, after which Anthropic executed the agreement and enabled HIPAA readiness. Both face the same task before protected health information (PHI) passes through a Claude API feature: confirming that the feature is covered. For each of them, the official answer is in the Business Associate Agreement (BAA) that it signed.